A backend developer sends the same long product manual at the start of every request to Claude and suspects that the repeated text is not being reused the way she intended. So far she has been comparing request logs by eye, and her team avoids anything still in beta.

Cache diagnostics is the feature to look at, and it meets the team's rule. Version 12.51.0 (2026-09-28) of the Anthropic C# SDK made cache diagnostics generally available (GA). It appears as `diagnostics` in two places: on `MessageCreateParams`, the type that holds the parameters for creating a message, and on `Message`, the type that represents the message itself. After upgrading to 12.51.0 she can work with `diagnostics` on those two types.